**`client.Beta.Compliance.Review.Cases.Respond` in the Anthropic Go SDK**

`Respond` is the beta method that sends a response to a compliance review case. It takes three arguments: a context, the case ID as a string and an `anthropic.BetaComplianceReviewCaseRespondParams` value. The HTTP call is POST /v1/compliance/review/cases/{case_id}/respond. What comes back is `*anthropic.BetaComplianceReviewCase` and an error, the same types that `Cases.Get` returns.

```go
var params anthropic.BetaComplianceReviewCaseRespondParams
reviewCase, err := client.Beta.Compliance.Review.Cases.Respond(ctx, caseID, params)
```